**A version comparison screen meets Microsoft Foundry**

A supermarket chain's merchandising team wants a screen showing how its packaged shelf-layout guidance changed between revisions. The developer intends to fetch each revision's files from the platform and compare them, and the chain reaches Claude through Microsoft Foundry.

The guidance is an Agent Skill, a directory of instructions and optional resources that extends Claude. Agent Skills are stable on Microsoft Foundry, with two limits. They work only on deployments hosted on Anthropic, so the developer should confirm the deployment type first. In addition, the skill version download endpoint is not supported on Foundry:

```
GET /v1/skills/{skill_id}/versions/{version}/content
```

The comparison screen cannot rely on that call there. The team can instead build it on its own saved copies of each revision's files, while still using the Skill on a Hosted on Anthropic deployment.